**What does the "Search and Act" guide in the Zoom plugin actually cover?**

It is a set of patterns for finding meetings and then taking action on them using the current Zoom MCP tool surface. The guide belongs to the zoom-mcp skill of the partner-built Zoom plugin in Anthropic's knowledge-work-plugins repository on GitHub. It starts with a search by topic or time range through `search_meetings`. Three follow-on patterns build on that search: inspecting a meeting's assets with `get_meeting_assets`, inspecting recording resources with `get_recording_resource`, and creating a Zoom Doc with `create_file_with_content`. The guide also explains when a request should be handed off to the plugin's REST API skill, and it closes with example prompts.